**A small team with too many pull requests to review for security**

Priya leads a twelve-person backend team that merges dozens of changes a week. One engineer reviews security when he has time, and subtle flaws slip past everyone else. She wants something that keeps looking at the code without pulling people off feature work.

Claude Security addresses that shortage. It is a capability built into Claude.ai, available in beta to Claude Enterprise accounts. It watches codebases continuously for security vulnerabilities, follows each finding until it is fixed, and proposes targeted patches. The patches are suggestions: Priya's team reviews them and applies them.

The feature exists because most engineering teams have neither the reviewer-hours nor the skills to catch sophisticated vulnerabilities in every change, and many issues are easy to overlook without a security-focused mindset. Once her organization has enabled it, Priya starts at claude.ai/security.